**Running Claude commerce agents on Vertex AI, Bedrock or Foundry**

Moving the shopping or merchant agent from Anthropic's commerce-agents repository to GCP Vertex AI, AWS Bedrock, Microsoft Foundry or a gateway depends on how each runtime is told where to connect. Any `anthropic` client can be handed to the runtimes as `client=`. For the Agent SDK runtimes, the CLI environment determines the platform. The details for these targets are written up in `docs/deployment.md`.